**Can I change our organization-wide rate limits through `client.organization.rate_limits.update` in the Anthropic Python SDK? I saw an update call for rate limits somewhere.**

That resource has no `update`. The only method on `client.organization.rate_limits` is `list(**params)`, which sends GET /v1/organizations/rate_limits and returns `SyncPageCursor[OrganizationRateLimit]`.

```python
# client is an Anthropic Python SDK client
org_limits = client.organization.rate_limits.list()
```

The update call you remember most likely belongs to workspace rate limits, which are a different resource. `client.organization.workspaces.rate_limits` has both `list` and `update(rate_limit_id, *, workspace_id, **params)`, and it works with the `WorkspaceRateLimit` type rather than `OrganizationRateLimit`.